**Q: I was planning to try a new MCP server somewhere isolated first, before it gets near production. Is that the right instinct?**

It is, and Anthropic's guide "Scaling agentic coding across your organization" recommends exactly that under the name integration sandboxing. New MCP (Model Context Protocol) servers, which add context and functionality when integrated with Claude Code, should be tested in isolated environments before production deployment. During that testing, the guide says to monitor three things: data flow, API calls, and security behavior. The purpose is to identify potential risks before they affect your main codebase.